"We're on Foundry" is all the ticket says. A contractor has been asked to speed up a car-rental chain's pickup-instructions bot and lower its bill, and needs to know which models allow that tuning.

The tool is the effort parameter: a lower level such as `low` gives faster, cheaper responses at some cost in capability. Before choosing a model, the contractor has to learn the hosting, because effort support on Microsoft Foundry depends on it. Microsoft Foundry (hosted on Anthropic) lists 18 models. Microsoft Foundry (hosted on Azure) lists seven: Claude Opus 5.5, Claude Opus 5, Claude Opus 4.8, Claude Sonnet 5.6, Claude Sonnet 5.5, Claude Sonnet 5 and Claude Haiku 5.5.

Either hosting lists effort for the Messages API only, with no Managed Agents entry, so the level goes on the request. As a Python argument:

```python
output_config={"effort": "low"}
```